Halima is the only systems administrator at a regional credit union. While checking whether a Claude setting in Slack was made for the whole workspace, she sees a workspace identifier that does not match the one she typed into her configuration.

The two are different kinds of identifier. She is using the `anthropic_beta_claude_tag_slack_channels` data source from the Anthropic Terraform provider, which is in public beta. There, `items.sources` names the settings level each value comes from. The `slack_workspace` member of `items.sources.environment_id` and of `items.sources.guest_policy` has a read-only string called `slack_workspace_id`. It is the workspace's identifier and starts with `slws_`.

The data source's required argument is also named `slack_workspace_id`, but it takes Slack's identifier for the workspace, not the workspace object's `id`. Slack's workspace identifiers start with `T`, such as `T0123ABCD`, so Halima keeps that value in the argument.